Before writing any code for a wedding planning site's printable day-of schedule, a developer sketches out an agent, a session and an environment, assuming Claude needs all three to produce a PDF.

None of them is required. Agent Skills, which are packaged instructions and files that Claude loads when relevant, work directly on the Messages API. That route is separate from Managed Agents and does not touch `client.beta.agents`, `sessions` or `environments`. Skills are switched on through the `container` parameter, alongside the code execution tool:

```python
response = client.messages.create(
    model="claude-opus-5-6", max_tokens=16000,
    container={"skills": [{"type": "anthropic", "skill_id": "pdf", "version": "latest"}]},
    tools=[{"type": "code_execution_20260521", "name": "code_execution"}],
    messages=[{"role": "user", "content": "Make a PDF schedule for this wedding day: ..."}],
)
```

This Python call to Claude Opus 5.6 carries no beta header.